A project split across a frontend repository and a backend repository can be mounted into one Claude Managed Agents session, for instance at `/workspace/frontend` and `/workspace/backend`. Every repository is described separately, with a URL, a mount path and an authorization token of its own. In Go, that means one `OfGitHubRepository` entry per repository in the `[]anthropic.BetaSessionNewParamsResourceUnion` slice used as `Resources` for `client.Beta.Sessions.New`.

```go
var resources []anthropic.BetaSessionNewParamsResourceUnion
for _, name := range []string{"frontend", "backend"} {
    resources = append(resources, anthropic.BetaSessionNewParamsResourceUnion{
        OfGitHubRepository: &anthropic.BetaManagedAgentsGitHubRepositoryResourceParams{
            URL:                "https://github.com/org/" + name,
            MountPath:          anthropic.String("/workspace/" + name),
            AuthorizationToken: "ghp_your_github_token",
        },
    })
}
```